**Choosing a URI scheme for an MCP resource: a decision guide**

A resource in the Model Context Protocol (MCP) is data that a server shares with a client as context for a language model, and each one is identified by a URI. Version 2026-07-28 of the specification defines three standard schemes for those URIs: `https://`, `file://` and `git://`. The set is open, so an implementation can always add custom schemes of its own. Four questions lead to a suitable choice.

**Can the client get the resource from the web by itself?** If the client is able to fetch and load the content directly, without reading it through the MCP server, `https://` fits. The scheme represents a resource available on the web, and servers SHOULD reserve it for this case.

**Does the content live online but reach the client only through the server?** Then `https://` is the wrong signal. The server SHOULD pick a different scheme or define a custom one. That the server downloads the content over the internet behind the scenes does not change this advice, because the test is what the client can do unaided.

**Is the resource part of a Git integration, or does it act like a filesystem?** Git version control integration has the `git://` scheme, and filesystem-like resources have `file://`.

**Does nothing standard describe it?** Define a custom scheme. It MUST be in accordance with RFC 3986, and its design has to take the guidance on the standard schemes into account.

| Situation | Scheme |
|---|---|
| Client loads the web resource directly | `https://` |
| Server fetches online content for the client | Another scheme, or a custom one |
| Git version control integration | `git://` |
| Filesystem-like data | `file://` |
| Anything else | Custom, conforming to RFC 3986 |